A backend developer at a logistics firm had been told that the company would use Claude through Google Cloud, and she was piecing together her training from scattered blog posts. She wanted one ordered path instead. Claude Academy has a course for this situation, titled "Claude with Google Cloud's Vertex AI". It starts with Accessing Claude with the API, then moves through Prompt evaluation, Prompt engineering techniques, Tool use with Claude, Retrieval Augmented Generation, Features of Claude, Model Context Protocol, and Agents and workflows. A Final assessment closes the course. To follow it, she opens Courses in Claude Academy, picks "Claude with Google Cloud's Vertex AI", and works through the eight topic modules in order before taking the final quiz.